**Minimal curl call to Get Messages Usage Report**

Get Messages Usage Report, the legacy Claude API endpoint for an organization's Messages API usage, can be called with two headers and one query parameter:

```bash
curl -G https://api.anthropic.com/v1/organizations/usage_report/messages \
    -H 'anthropic-version: 2026-10-21' \
    -H "Authorization: Bearer $ANTHROPIC_API_KEY" \
    -d 'starting_at=2024-10-30T23:58:27.427722Z'
```

The headers set the API version and supply the key. The `starting_at` parameter selects the time buckets that start on or after the given timestamp. Since the endpoint is part of the legacy Usage and Cost API, new integrations should use `GET /v1/organizations/analytics/usage` instead.